**Can I turn on Anthropic's Compliance API myself, or do I have to go through sales?**

You can do it yourself if you run a Claude Enterprise organization or an eligible standalone Claude Console organization, meaning one with no parent organization above it. Both have self-service access to the Compliance API. What you need is the right role, and the role depends on where you are working. In the Claude Console, setup requires an organization admin. In claude.ai, it requires the primary owner or an organization owner. On admin.claude.com, it requires a parent organization owner. Note the word "eligible" for standalone Console organizations: self-service access covers the eligible ones, so being standalone does not settle the question by itself.